**Replacing the `AllowAnthropicCMEKCrypto` statement**

`AllowAnthropicCMEKCrypto` is the statement to replace in an AWS KMS key policy when limiting a customer-managed encryption key (CMEK) to specific Claude Platform workspaces. The new version carries a compartment condition. It needs your Anthropic organization ID and the compartment ID (the workspace's identifier in the policy) of every workspace that uses the key. Those values go in its `Condition` block:

```json
"Condition": {
  "StringEquals": {
    "kms:EncryptionContext:anthropic:org_uuid": ["<ORGANIZATION_UUID>"]
  },
  "StringEqualsIfExists": {
    "kms:EncryptionContext:anthropic:compartment_uuid": ["<COMPARTMENT_UUID>"]
  }
}
```